**Five dollars is written "500": changing a cap from Python**

Dollar amounts have to be converted to whole cents and written as strings before they go into a Claude Managed Agents (beta) session budget. For a $5 limit the value is `"500"`, and decimal forms such as `"25.00"` are rejected. On a session that already has a budget and has consumed less than the new amount, the Python SDK applies the change through `client.beta.sessions.update`, and reading `updated_session.budget.max_list_cost.amount` confirms it.

```python
new_budget = {
    "type": "limit",
    "max_list_cost": {"amount": "500", "currency": "USD"},
}
updated_session = client.beta.sessions.update(session.id, budget=new_budget)
print(updated_session.budget.max_list_cost.amount)  # 500
```